**Q: I'm building the dependency chain for our Claude Desktop deployment on Windows. Which runtimes or frameworks should I sequence ahead of the `.msix`?**

None. The Claude Desktop `.msix` package is self-contained, so your Claude for Government deployment has no separate runtime or framework to install first, and you can drop that step from the sequence. That statement is about the package's own prerequisites. Git for Windows is a different matter tied to Code sessions: it is needed for sessions that use a Git worktree and for hooks written for Bash, and Claude Desktop versions earlier than 2.9939.2 need it for every Code session.